**Q: Key uploaded, custom connector saved in Claude Tag. Is there anything left to do on the Google side before Claude can read our Docs and Gmail?**

Yes. To reach Google Workspace data (Drive, Calendar, Gmail, Docs), the service account behind a Claude Tag connector needs domain-wide delegation, which you configure in your Google Admin console.

The service account's delegation entry must list every scope that you entered in the connector's **Scopes** field. If you left **Scopes** empty, list `https://www.googleapis.com/auth/cloud-platform`, because that is what the connector requests by default. Google refuses the token request when a requested scope is missing from the entry. Google's guide to the setup is at https://developers.google.com/identity/protocols/oauth2/service-account#delegatingauthority.